**Which request bodies stayed escaped after Anthropic C# SDK 13.10.0**

Whether a request body still carried `\uXXXX` escapes after the 2026-11-17 release of the Anthropic C# SDK, version 13.10.0, depended on whether the SDK rewrote that body. Ordinary bodies stopped escaping most non-ASCII text and characters such as `<` and `&`, while rewritten ones did not change. The rewritten group covered requests made through `AnthropicVertexClient` and `AnthropicBedrockClient`, plus only some of those passing through `AnthropicBedrockMantleClient` and `BetaRefusalFallbackHandler`. For `BetaRefusalFallbackHandler`, the escaping of rewritten bodies ended on 2026-12-09 with 13.19.0.